**Coming from Node event emitters, I'd much rather attach a callback than write a `for await` loop. Can I stream Claude's output that way?**

Yes, through the streaming helper `client.messages.stream(...)` in the Anthropic TypeScript SDK. It provides event handlers and accumulation, meaning it builds up the final message for you as the stream runs:

```typescript
const client = new Anthropic();

const stream = client.messages
  .stream({
    model: "claude-opus-5-6",
    max_tokens: 1024,
    messages: [{ role: "user", content: "Explain closures briefly" }]
  })
  .on("text", (text) => {
    console.log(text);
  });

const message = await stream.finalMessage();
console.log(message);
```

The handler registered with `.on("text", ...)` deals with text as it arrives. Awaiting `stream.finalMessage()` then returns the complete message, so one request serves both live output and the finished result.